**Q: Reviewing a contractor's pipeline that calls `GET /v1/compliance/activities` with no filters. For Security posture coverage, where could it still go wrong?**

The unfiltered Compliance API Activity Feed already delivers Security posture activities, so the review comes down to two items.

**Unrecognized values.** Read the handler and confirm that it passes through any `type` or field value it doesn't know. The type involved here is `org_security_control_attestation_updated`.

**Late activities.** Read the query logic. These activities can become queryable late, with a `created_at` already in the past, and a pipeline that only requests newer activities misses them. It should re-read a 4-hour look-back window on every run and a 15-day window once a day, deduplicating on `id`.